**Why testing a Claude prompt doesn't end at launch**

Two things about a deployed Claude application never hold still. Engineers revise the prompt, and any revision may turn correct answers into wrong ones. Meanwhile, the inputs that users send shift over time and gradually stop looking like the test cases. Each kind of change needs its own check: one before a prompt change is released, and one on the real requests the app handles after release. The tool for both is the application's eval, its scored test of answer quality, kept running in production.